Four constraints shape any plan to build on Zoom Mail: which account the integration runs under, how an email is formatted, where a mail plugin can run, and what HTML the mail editor accepts. In order, these call for Zoom Workplace Pro or higher with Zoom Mail, RFC 2822 messages in base64, the Mail tab only, and Tiptap-compliant HTML. All four are listed as limitations in `zmail-sdk.md`, the Zoom Mail reference belonging to the `zoom-apps-sdk` skill of the partner-built Zoom plugin in anthropics/knowledge-work-plugins.